Seven tools relate to surveying digital twins, the models of users that are built from a company's data. Their names are `list_surveys`, `cancel_survey`, `design_survey`, `create_survey`, `get_survey`, `get_survey_results` and `get_survey_progress`. They belong to the august connector for Claude, whose marketplace listing names sending surveys to whole segments as one of the things a user can do directly in Claude.